Filling in a release-readiness sheet, the product manager of a retail staff-training chatbot reaches the row for "summarize the chat when a shift ends". She hopes that picking the right hosting option will let her mark the dependency as out of beta.

No option does. The underlying feature is on-demand compaction, in which the application sends the `compaction` parameter and Claude returns a summary to continue from. It carries beta status everywhere it is offered:

- Claude API
- Amazon Bedrock
- Claude Platform on AWS
- Microsoft Foundry
- Claude Models on Google Cloud (Anthropic managed)
- Claude Models on Google Cloud (Google managed)

The beta's name is `compact-2026-09-04`. On Amazon Bedrock's `bedrock-runtime`, where the status is also beta, the feature is reached through the InvokeModel API and the beta goes in the request body.